**Worked Example: Matching Two App Ideas to Zoom's Android Scenarios**

A developer has two Android app ideas and wants to compare them with the patterns in the Zoom plugin, a Claude plugin kept in the partner-built section of Anthropic's knowledge-work-plugins repository on GitHub. The plugin's video-sdk skill offers five high-level Android scenarios for the Zoom Video SDK. They cover a telehealth mobile room, a creator live session app, support escalation with media, field operations collaboration, and an education small-group Android client.

**Idea one: a live question-and-answer show run by two presenters.**

The presenters want to manage who speaks and see which participants are waiting. Of the five scenarios, the creator live session app fits. It gives moderation controls to a host and a co-host, and it includes a hand-raise queue. It also specifies that participant tiles, the on-screen elements that represent participants, are updated in an event-driven manner. The developer writes down three items: moderation controls for both roles, the queue, and tile updates triggered by events.

**Idea two: a tool for a technician who needs advice on a machine.**

The technician stands beside the equipment, and the specialist is somewhere else. Field operations collaboration matches this idea, because in that scenario on-site staff share their camera feed with remote experts. The scenario has a second part, which is capturing snapshots and logging by means of the event timeline, and it labels that capture as optional. The developer lists camera sharing as the main feature and marks snapshots and logging as optional additions.